**Can I use the Monitor tool in Claude Code if my team runs it through Amazon Bedrock?**

Yes, as of Claude Code 2.1.310. That release added the Monitor tool and plugin monitors for sessions running on Bedrock, Vertex, and Foundry. The same change made them available when telemetry is disabled or when nonessential traffic is disabled.

One restriction came with the addition: in those same settings, Claude Code 2.1.310 also began blocking long foreground sleeps. A session on Bedrock, Vertex, or Foundry, or one with telemetry or nonessential traffic turned off, therefore gained the Monitor tool and plugin monitors and, in the same release, had long sleeps in the foreground blocked.